Moving from Anthropic's client SDK to hand-built HTTP calls adds one job that the SDK had been doing automatically: stating the Claude API version. Each request must carry that version in a request header, and once the SDK is out of the picture the developer's own code has to supply it. The value is a date such as `2026-10-21`, and the header that holds it is `anthropic-version`. A complete example is `anthropic-version: 2026-10-21`.